**Pinned fingerprints versus a local verifier key set**

Pinning fingerprints and holding the verifier key set locally are two ways a self-built verifier can trust the keys that sign the Access Transparency transparency log (beta). Each handles a key rotation differently. A verifier that pins Anthropic's published fingerprints needs the new fingerprint and its switch date in place before that date arrives. A verifier that holds the key set locally fetches the set again on meeting a signature whose key hash it does not hold.